Chat history in the Claude for Microsoft 365 add-ins (Excel, PowerPoint, Word, and Outlook) is stored locally in the browser, and the user can clear it from Settings at any time. Clearing it removes only that browser copy. The messages and attached files that Anthropic keeps are not deleted by this action, because the add-ins also send conversations to Anthropic.